**Progress updates change where an agent's notes land**

Progress updates are a behavior of certain Claude models, and the Thinking documentation lists which ones. On those models, the notes an agent writes between tool calls come back from the Claude API as thinking blocks. This matters to anyone adding an instruction that tells the agent to drop its commentary between tool calls for lower latency. The behavior is model-specific, so read the migration guidance for the target model before writing the instruction.